One commit was meant to do everything. A photo-printing service is renaming the skill that its layout assistant uses, so the developer changed `display_name` on the `anthropic_skill` resource and added `deletion_protection = false` in the same pull request. The plan failed anyway.

Changing `display_name` replaces the skill, and the Anthropic Terraform provider refuses to destroy or replace a resource while `deletion_protection` is on. The provider takes that setting from Terraform state, which still says `true` until an apply records the new value. A single apply therefore cannot turn protection off and also destroy the resource.

He splits the work in two:

1. Set `deletion_protection = false`, leave `display_name` as it was, and apply.
2. Change `display_name` and apply again.

The second step deletes all versions of the old skill as part of the replacement.